The `openshell-sandbox` skill is a step-by-step walkthrough for setting up NVIDIA OpenShell as the self-hosted sandbox for Claude Managed Agents. It lives at `managed-agents/self-hosted-sandboxes/openshell/setup-skill.md` in the anthropics/claude-quickstarts GitHub repository. Its steps cover the host check, installing OpenShell, creating the agent and environment, running a first session, confirming that the policy held, and changing `policy.yaml` for one's own agent. Each step says what to run, what a healthy result looks like, and what to do when the result is not healthy.